**Briefing: Claude Code Gains an Admin Cap on Effort Level**

*What changed.* An entry in Anthropic's changelog on claude.com, titled "Admins can now cap the effort level in Claude Code," announced a new setting named `maxEffortLevel`. The effort level is something Claude Code users pick, and this setting lets an administrator define the highest level available to them.

*Stated purpose.* Anthropic frames the change around cost control. In the entry's words, "Admins can now keep spend predictable by capping the effort level in Claude Code."

*Who it is for.* The changelog files the entry under the department "IT and admins." The account types it lists are Team, Enterprise and API.

*Where it takes effect.* The cap is not limited to one route to Claude. According to the entry's summary line, "A new setting caps the effort level on every provider, including Amazon Bedrock, Google Cloud, and Microsoft Foundry." The three named platforms are examples within that wider scope: the claim covers every provider. An organization that runs Claude Code through Google Cloud is therefore covered by the same `maxEffortLevel` setting as one that runs it through Amazon Bedrock or Microsoft Foundry.

*Summary for IT staff.*

| Item | Detail |
|---|---|
| Product | Claude Code |
| Setting | `maxEffortLevel` |
| Goal | Keeping spend predictable |
| Department | IT and admins |
| Account types listed | Team, Enterprise, API |
| Provider scope | Every provider, including Amazon Bedrock, Google Cloud and Microsoft Foundry |